**How do I get a long list of findings from the coordinator to a worker in a Claude Managed Agents (beta) multiagent session? Is there some shared memory between them?**

There are two channels. The coordinator can put the information in the message it delegates with, or it can write it to disk, because all threads in the session share the same container and filesystem. Conversation history isn't shared, so findings that exist only in the coordinator's own turns never reach the worker.

For your list, the coordinator could save the findings to a file and name that file in the delegated message, or include them in the message directly. Threads are persistent, so a subagent called earlier still retains its own prior turns when the coordinator sends a follow-up.